# Worked example: finding the Claude Code session behind a pull request

Priya has review comments on a GitHub pull request that she created from a Claude Code session last week. She remembers that the session's name involved "auth" and tries her guess from the shell:

```bash
claude --resume auth
```

The name turns out to be ambiguous, so Claude Code opens the session picker, its interactive list of saved conversations, with `auth` pre-filled as the search term. Had she typed `/resume auth` inside a running session, she would have received an error instead. She could also have opened the picker directly, using `claude --resume` with no arguments or a bare `/resume`.

She presses `Esc` to leave search mode. Her repository has several git worktrees, so she presses `Ctrl+W` to list sessions from all of them. That shortcut is shown only in multi-worktree repositories. `Ctrl+A` would widen the list to all projects on her machine, and `Ctrl+B` would narrow it to the current git branch. A second press of any of the three undoes it.

Next she presses `/` to search again. Any printable character other than `Space`, `j`, or `k` would also start a search, since those three have their own jobs in the picker. She pastes the pull request URL, and the picker finds the session that created it. GitHub, GitHub Enterprise, GitLab, and Bitbucket pull or merge request URLs all work.

To check the result she highlights the row (`↑`/`↓` or `k`/`j` move the highlight) and presses `Space` for a preview of the content. `Ctrl+V` previews too, on terminals that don't treat it as paste. She gives the session a clearer name with `Ctrl+R` and resumes it with `Enter`.